The scope of global endpoint pricing, as Anthropic introduced it on September 29, 2025, was two platforms: Amazon Bedrock and Vertex AI. It applied to Claude as offered through those services. The announcement came with an explicit exception, stating that pricing on the Claude API was unaffected by the change.